Noor, a podcast producer, wants to see whether her show-notes instructions improve Claude's work, and she would rather not wait through one batch of trials and then a second batch for comparison.

Step 1 of the evaluation process in the skill-creator skill (anthropics/claude-plugins-official) has Claude spawn two subagents per test case in the same turn: one with the skill and one baseline to compare against. Claude is told not to start with-skill runs first and return for baselines later. Launching everything at once means it all finishes around the same time.

The with-skill run gets this brief:

```
Execute this task:
- Skill path: <path-to-skill>
- Task: <eval prompt>
- Input files: <eval files if any, or "none">
- Save outputs to: <workspace>/iteration-<N>/eval-<ID>/with_skill/outputs/
- Outputs to save: <what the user cares about — e.g., "the .docx file", "the final CSV">
```

For Noor, the outputs to save would be the finished notes.